# How to attach names to project IDs in a usage report

Suppose a report from the Usage and Cost Analytics API (Claude Platform, beta header `analytics-usage-cost-2026-08-24`) is grouped by `claude_project_id`, and a project has no name. The ID's prefix determines which call to make.

**Step 1. Collect the distinct IDs.** An ID can repeat, with the same tag value, when the request sets `time_bucket_width` or groups by a further dimension. Each period or combination is then its own row, so reduce the rows to a list of unique IDs.

**Step 2. Sort the IDs by prefix.** Expect `claude_proj_` and `chan_`. An upgraded project can be listed under one ID of each kind, so two IDs don't always mean two projects.

**Step 3. For `chan_` IDs, call Get Project Usage.** Get Chat Project Usage is the wrong call for them. Read `project_name` (Java and PHP: `projectName`; C# and Go: `ProjectName`). It is `null` for private projects, deleted projects, and projects with no name. The SDKs express that as `None` in Python, `nil` in Ruby, `Optional.empty()` in Java, and `""` in Go. You might not be able to match those IDs to names.

**Step 4. For `claude_proj_` IDs, use Get Chat Project Usage.** It omits any project that had no chat activity between `starting_date` and `ending_date`.

**Step 5. Widen the range for the missing `claude_proj_` IDs.** When a project had chat activity outside the first range, a wider one can return its name. The earliest possible start is January 1, 2026.